**I ran a Claude batch about six weeks ago. It still shows up, but I can't download the output. Did something break?**

Nothing broke. Results from Claude's Message Batches API, the asynchronous bulk-processing feature, are available for 29 days after the batch is created. Once that window closes, the batch itself can still be viewed, but its results are no longer available for download. A six-week-old batch is past the cutoff, which matches what you see.

The 29 days are counted from creation, not from the moment processing ended or from your first download. Save results to your own storage within that period if you want them afterward.